# How Claude Identifies Itself When a Customer Adds a Custom Connector

A remote MCP (Model Context Protocol) server can reach Claude users as a *custom connector*, which a customer adds by entering the server's URL. When that server uses OAuth 2.0, Claude acts as the OAuth client and has to identify itself to the server's authorization server. It has three ways to do so.

**Client ID Metadata Document (CIMD).** Claude identifies itself with a metadata document. Anthropic hosts this document for Claude, so neither the customer nor the server's developer publishes it. The authentication type is `oauth_cimd`.

**Dynamic Client Registration (DCR).** Claude is registered as a client through the mechanism defined in RFC 7591. This type is `oauth_dcr`, and Claude supports it by default.

**A client ID entered by the customer.** The customer registers an OAuth client with the server's developer, receives a client ID, and types it into the dialog for adding the connector. This route is the alternative to CIMD and DCR.

The three routes differ in what they ask of the customer. Only the third requires a registration with the developer beforehand. For that reason, a developer building a remote MCP server for Claude should support CIMD or DCR on the authorization server: with either one in place, a customer can add the URL and connect without first registering a client.

One shared authentication infrastructure backs claude.ai, Claude Desktop, Claude mobile, Claude Code, and Cowork, so the requirements on the authorization server apply across all of those surfaces.